The cluster team at a music-streaming startup rolled out a newer agent server on Kubernetes, but the console still has no page for flagged sessions. The startup log complains about the database.

Which fix applies to this self-hosted Managed Agents server depends on the wording. If the log has `the database has not applied`, the migration that risk detection needs must run again, and on Kubernetes applying the change runs it.

If the log has `lacks privileges` or `could not be checked`, the servers' database role needs privileges on the new tables. Set `migrate.grantTo` in the values file to that role's name, apply the change, and then restart the servers. To see the wording, print the log before any restart:

```bash
kubectl -n cma-server logs -l anthropic.com/role=server --tail=-1 --prefix
```